**Briefing: willfulness and the `fto-triage` skill**

*Subject.* The `fto-triage` skill, part of the `ip-legal` plugin in Anthropic's claude-for-legal repository, takes a first look at potentially blocking patents ahead of a formal freedom-to-operate study. Several of its rules respond to the risk of willful infringement.

*The legal risk as the skill states it.* Patent infringement is strict liability. Willful infringement can follow from knowing about a patent and proceeding anyway, and the skill says it triples damages under 35 U.S.C. § 284.

*Why the triage itself matters.* In the skill's words, "Reading this triage is reading something about patents." Such reading can, in some circumstances, factor into a later willfulness analysis. That is one reason the output is marked privileged when a lawyer is the user, and is framed as research to take to counsel when the user is not a lawyer. Specific patents that the triage surfaces should not be discussed outside privileged channels.

*What the memo carries.* The skill has Claude save the memo in the matter folder or practice outputs folder with a work-product header chosen by role. The ending contains recommended next steps, then a willfulness note stating that knowledge of specific patents factors into willfulness if the company goes ahead without further counsel review, and, for non-lawyers, the non-lawyer gate.

*Which way to err.* The skill prefers too many flags to too few. Missing a blocking patent is a "one-way door": the product launches, a deposition follows a year later, and treble damages are on the table. Listing too many is a "two-way door," since the attorney narrows the list in a read-through. The instruction is always to stay on the two-way side.